**Where does a GitHub Actions job download `mcp-publisher` from, and how does it pick the right file for the runner?**

The example MCP Registry workflows fetch the publishing tool from the registry's GitHub releases, building the filename from the runner's operating system and architecture:

```bash
os="$(uname -s | tr '[:upper:]' '[:lower:]')"
arch="$(uname -m | sed 's/x86_64/amd64/;s/aarch64/arm64/')"
archive="mcp-publisher_${os}_${arch}.tar.gz"
base_url="https://github.com/modelcontextprotocol/registry/releases/download/${MCP_PUBLISHER_VERSION}"

curl --fail --location --silent --show-error --output "$archive" "$base_url/$archive"
curl --fail --location --silent --show-error --output "$archive.sigstore.json" "$base_url/$archive.sigstore.json"
```

Here `os` is `uname -s` in lowercase, while `arch` is `uname -m` with `x86_64` renamed `amd64` and `aarch64` renamed `arm64`. Two files come down: the archive and its Sigstore bundle, which is used to verify the archive before extraction. `MCP_PUBLISHER_VERSION` holds the pinned release tag, `v1.8.1` in the examples. The MCP Registry is currently in preview.